The multimedia rule in the AI Contribution Policy of the Model Context Protocol (MCP) project prohibits posting AI-generated multimedia. It names images, audio and videos, and the list is explicitly not limited to those three. The stated reason is that the project is simply not the right place for such material. Disclosure of AI use makes no difference, and a violation can bring a ban from the `modelcontextprotocol` organization and its community spaces, up to and including a permanent one.